**C# deserializer fails on unfinished JSON from Claude**

*I'm new to the Claude C# SDK. With a JSON schema set, the output ends partway through an object. What setting am I missing?*

Look at the stop reason first. A structured output that was cut off by the token limit has `stop_reason: "max_tokens"`, and the fix is to retry with a higher limit. In the C# SDK that setting is `MaxTokens`. The Go SDK uses `MaxTokens` as well, the Java and PHP SDKs use `maxTokens`, and the API parameter is `max_tokens`.

For sizing, leave room for about twice the output that you expect, and include thinking in that estimate, because thinking tokens count toward the limit. If you expect roughly 1,000 tokens in total, allow about 2,000.